A finance manager at a large health system is reviewing staffing costs and finds thousands of hours spent by skilled staff reading patient charts to fill in standardized quality reports. He wants to know what the work involves and whether the hours are plausible. The work is clinical data abstraction: turning patient records into data ready for a clinical registry, which collects standardized data on patients with a common diagnosis, procedure or condition. Trained abstractors read charts, interpret physician notes, reconcile conflicting documentation and apply clinical judgment where the record isn't clear. Anthropic's April 8, 2026 article on Carta Healthcare gives figures for comparison. A routine case can take 60 minutes, and a complex one can take five or six hours. For a large health system, that adds up to more than 11,000 hours of skilled labor annually for a single registry program.